When Claude needs your code to do something, such as look up weather through a `get_weather` tool, it stops generating and hands the call to you. The Claude Messages API marks that moment with the stop reason `"tool_use"`. In Python, walk through the content and pick out the calls:

```python
if response.stop_reason == "tool_use":
    for block in response.content:
        if block.type == "tool_use":
            print(block.name, block.input)
```

`block.name` identifies the tool and `block.input` supplies its arguments. Run the tool, then send its output back for the final answer. This handling assumes that the Resumable Messages beta is off.